Leaving the explanatory text of an Agent Skill blank is not allowed, and neither is letting it run past 1,024 characters or wrapping parts of it in XML tags. Within those bounds, an author should cover both the Skill's function and the situations that call for it, for instance that it analyzes spreadsheets and applies when a user asks about spreadsheet data. That text goes in `description`, which joins `name` as one of the two YAML frontmatter fields that `SKILL.md` requires.